**Folder guide: `examples/support-desk/example-run/` in single-agent-loop-kit**

This folder of Anthropic's `anthropics/single-agent-loop-kit` repository holds the output of a real runbook run on the fictional Tamberwick Home support desk: a baseline, then a first change that folded the returns subagent into the main agent. It shows what the kit produces before you spend anything. Open it only once your own audit is done, since the plan inside reveals the verdicts.

| Path | Contents |
| --- | --- |
| `plan/PLAN.md` | The plan written by the audit, with a verdict for each subagent, the eval and the worklist |
| `plan/inventory.tsv` | One row for each subagent, giving the evidence behind its verdict |
| `results/baseline/` | 24 graded rows and 24 traces for the system as it started |
| `results/v1/` | The same for the returns fold, plus `change.md`, a one-line note of what changed |
| `fold-returns.diff` | The code change that produced v1 |
| `as-tool/` | A second run, with its own `README.md` |

The names `baseline` and `v1` identify the two variants: the starting system and the system after the returns fold. To print their results from the recorded logs, change to `examples/support-desk` and run:

```bash
python3 ../../skill/scripts/compare.py example-run/results baseline v1
```

The `as-tool/` folder records a separate run. It was made a day after the first run of 2026-10-08 and used seventeen tasks. It has a fresh baseline of its own, and the change that it tests is the `diagnostics` subagent called as a tool.